Marcus, a security analyst, has three pages of notes in loose paragraphs about flaws that keep appearing in his company's code. He wants the automated pull request reviewer to look for them and wonders how to lay the notes out.

For the Claude Code Security Reviewer Action, a GitHub Action that uses Claude to audit code changes, a custom security scan instructions file should follow the same format as the default categories. Each category starts with a descriptive header in bold, written as `**Category Name:**`. Under it comes a bulleted list of specific vulnerabilities or patterns to check for, with clear, actionable descriptions:

```
**Category Name:**
- Specific vulnerability or pattern to check
- Another specific issue to look for
- Detailed description of what constitutes this vulnerability

**Another Category:**
- More specific checks
- Additional patterns to identify
```

Marcus groups his notes under such headers, saves the file, and passes its path to the `custom-security-scan-instructions` input.